People and teams named in an oncall handoff report appear as plain text rather than @-mentions; the owner slot of an open item, for instance, is `<who, plain-text name/team>`. Every time in the report is given as an absolute time with its timezone. Both conventions are set by the writing rules of the report template for the `oncall-handoff` skill, part of the claude-tag-oncall plugin in anthropics/claude-tag-plugins.